More complete legal work from Claude Opus 5.6 came with higher cost and length in Anthropic's testing. Across legal and research tasks, cost rose by 15–25 percent and response length by 25–35 percent once the model was instructed to leave no points out and to let the body of its work run as long as needed. Those increases are why developers should not apply the instruction by default. The instruction in question is the system prompt text that asks for full detail in written work.